For tracking projects, Anthropic's sales plugin comes with Atlassian (Jira) as its included server and names Asana and Linear as alternatives; the category's placeholder is `~~project tracker`. For information on competitors, the included server is Similarweb, and Klue and Crayon are the alternatives listed. That second category is competitive intelligence, written `~~competitive intelligence` in the shared naming of the knowledge-work-plugins repository.